**Q: MCP Events: what's the extension ID, and does it work on older protocol revisions?**

The identifier is `io.modelcontextprotocol/events`. As for older revisions, no: SEP-3415 (created 2026-10-05), which defines the Events extension for the Model Context Protocol, specifies it for protocol revision `2026-07-28` and later. The cutoff exists because Events depends on three things that earlier revisions lack: per-request client capabilities, `server/discover`, and `subscriptions/listen`. A server advertises the identifier in the capabilities it returns from `server/discover`, for example:

```jsonc
{
  "result": {
    "capabilities": {
      "extensions": {
        "io.modelcontextprotocol/events": {
          "listChanged": true,
        },
      },
    },
  },
}
```

SEP-3415 records the design as accepted, and the current specification governs any later changes.